totalVI is a model in scvi-tools that jointly models the two modalities of CITE-seq data, RNA and surface protein. According to the `citeseq_totalvi.md` reference in the scvi-tools skill of Anthropic's Bio-Research plugin, it does this for four purposes: to integrate data across batches, to denoise the protein signal, to learn a joint latent representation, and to enable cross-modal imputation.